**Q: Tokyo team here, and our sister office is in Sydney. Can each of us keep Claude traffic within our own geography on Bedrock while still using more than one region?**

Yes, by using an Amazon Bedrock inference profile. An inference profile spreads requests over several regions inside one geography, and Claude in Amazon Bedrock (`bedrock-mantle`) has four of them: US, EU, JP and AU.

For the Messages API, your Tokyo team would pick JP, which is listed for `ap-northeast-1` (Tokyo) and `ap-northeast-3` (Osaka). The Sydney office would pick AU, which is listed for `ap-southeast-2` (Sydney) and `ap-southeast-4` (Melbourne). These are two separate profiles, and no region lists both JP and AU.